**Q: I've been comparing plugins in the Claude marketplace, and my impression is that Functionize MCP ships with just one skill, named after the product. Is that right?**

No, there are two. The Functionize MCP plugin, which connects Claude to the hosted Functionize MCP server, includes a skill named `functionize` and a second one named `functionize-prompting`. You were probably thinking of the first. Both appear under "What's included" on the plugin's claude.com listing, next to the Functionize connector that connects to `mcp.functionize.com`. The listing describes the bundled skills as being for driving the server well, across test authoring, session management, and agent-orchestration workflows.